**Confirming that Claude Code is using Microsoft Foundry**

After setting the Foundry environment variables and launching Claude Code, you can check which provider and which Azure resource it picked up. A working setup reports `Microsoft Foundry` on the API provider line, and also displays whichever identifier you supplied, either the resource name or the base URL. The command that brings up this line, entered from within Claude Code, is `/status`.